**Troubleshooting a specialist team in Claude Managed Agents (Python SDK, beta)**

These checks compare a coordinator-and-specialists build with the working setup in the Claude Cookbook recipe "Multiagent: coordinate a specialist team" (May 3, 2026).

**The code uses `multiagent` without the beta identifier.** The `multiagent` config and event types such as `thread_created` and `thread_message_received` are features of the Managed Agents beta. Confirm that agent creation carries the identifier:

```python
BETAS = ["managed-agents-2026-04-01"]
# passed to client.beta.agents.create as betas=BETAS
```

**A file-reading specialist does not locate its data.** Read its system prompt, because that is where the recipe tells a specialist where to look. The case-study picker is pointed to `/mnt/user-data/case_studies/` and the pricing modeler to `/mnt/user-data/pricing_rules.md`. The recipe mounts its uploaded files at those same locations, so compare the prompt's path with the `mount_path` of each file resource.

**A specialist's report is hard for the coordinator to use.** Specialists deliver results to the coordinator with `send_to_parent`, and each system prompt ends by spelling out the JSON to send. The pricing modeler's prompt finishes this way:

```
Return via send_to_parent: {"options": [{"name": ..., "structure": ..., "year_one_total": ...}, ...]}
```

If a prompt lacks such a line, add one with the keys that role should return.

**Tool lists were copied between roles.** The recipe uses two forms of the `tools` argument:

```python
# web researcher
[{"type": "agent_toolset_20260401",
  "configs": [{"name": "web_search"}, {"name": "web_fetch"}]}]

# case-study picker and pricing modeler
[{"type": "agent_toolset_20260401"}]
```

Only the researcher has a `configs` list naming the two web tools. The agents that read mounted files give the toolset type alone.